**I tried to delete a storage bucket through the Claude API and got `external_storage_in_use`. Was anything deleted?**

The delete didn't erase the storage, but it may still have had an effect. In the Claude API's beta External Storage endpoints (`/v1/organizations/external_storage`), which manage buckets in your organization's own cloud account, `external_storage_in_use` is an HTTP 400 returned when the storage's status is `active` or `draining`. The error message says what to do next.

Be careful with `draining` storage: your delete may have started a removal that can't be undone. Fetch the storage and read `status.removal_started`:

```
GET /v1/organizations/external_storage/{external_storage_id}
```

If that value is true, delete the storage again later to finish the removal.